**Q: Meeting coming up soon. What will Common Room's Claude plugin give me beforehand?**

Use Call Prep, one of the features of the Common Room plugin in the Claude marketplace. Its listing says Call Prep pulls together four things before any meeting:

- a company snapshot
- attendee profiles
- recent signals
- talking points

"Signals" refers to the data the listing says the plugin draws on, namely product usage, engagement, and intent signals. So the material covers the company, the people attending, what has happened recently, and what you might raise in the conversation.